**Q: How do I check current price and specs for Seedance 2.0 R2V from the QuickDesign CLI?**

The QuickDesign skill gives two commands for live facts about Seedance 2.0 Reference-to-Video:

```bash
quickdesign cost seedance-2.0-r2v -d 12 -r 1080p   # exact compute
quickdesign video models | jq '.data[] | select(.slug=="seedance-2.0-r2v")'
```

The first computes the exact cost of a job, here one with a duration of 12 at `1080p`. The second lists the video models and pipes the JSON through `jq`, keeping only the entry whose slug is `seedance-2.0-r2v`, so you see that model's registry record. The skill presents both under the heading of live hard facts for the model.